**It has a parent thread, so it counts as a child, right?**

*In my Claude Managed Agents (beta) session's thread list, the advisor's thread has `parent_thread_id` pointing at the primary thread. Surely that puts it under the child limit.*

The parent link is real, but advisor threads are exempt from the 25-child-thread limit. Each consultation appears in the thread list with `parent_thread_id` set to the primary thread and an `agent` value that names the model you configured. With Claude Opus 5.6 as the advisor, it looks like this:

```json
{"type": "advisor", "model": "claude-opus-5-6"}
```

If your code tallies threads against the limit of 25, leave out those whose `agent` has the type `advisor`. These threads are spawned by the platform under the name `anthropic.advisor` and terminate themselves when the consultation is done.